To answer a single prompt, print the result and exit, the research-agent hosting example in Anthropic's claude-cookbooks repository has an ephemeral path, implemented in `run_once.py`. To serve the agent over HTTP, it has a hybrid path, a FastAPI server with SSE (server-sent events) in `server.py`. Dispatching between the ephemeral run and the server start is handled in the same `hosting/` directory by `entrypoint.sh`.